`anthropic_beta_telemetry_destination` is the resource of the Anthropic Terraform provider (in public beta) that defines an OpenTelemetry destination for an organization. It has six read-only attributes:

- `created_at`: the time the destination was created
- `delivery_health`: the most recent delivery results
- `header_names`: the names of the registered request headers
- `id`: the unique ID, in the form `tdst_...`
- `state`: whether the destination receives deliveries
- `updated_at`: the time of the last change to its configuration or state

Header values are write-only and are never returned, so `header_names` holds names alone.